**After a project upgrade, its spend shows no tag value**

*The row has the project's ID, but the tag is blank. Can I find all rows like that?*

In the Usage and Cost Analytics API's beta reports by project and project tag (beta header `analytics-usage-cost-2026-08-24`), a row with a project ID and no tag value holds usage from a time when the project had no value for that tag. An upgraded project whose tags weren't copied is one example, and it may be yours.

To list only the rows that have no tag value, filter for usage with no value. If you've changed the project tag recently and the report shows the previous value or none, check the report again later.